`ZoomSDKManager` is the example C++/CLI wrapper class in the Zoom plugin's guide "SDK Wrappers and GUI Integration" (Anthropic's knowledge-work-plugins repository). Declared as `public ref class ZoomSDKManager sealed` in the `ZoomVideoSDK::Wrapper` namespace, it is a singleton: callers reach it through a static `Instance` property, and the one object is created with `gcnew ZoomSDKManager`. It offers three methods for initializing, joining a session and leaving it.

```cpp
public ref class ZoomSDKManager sealed {
public:
    static property ZoomSDKManager^ Instance {
        ZoomSDKManager^ get() { return m_Instance; }
    }

    bool Initialize(String^ sdkDllPath);
    bool JoinSession(String^ sessionName, String^ token, String^ userName);
    void LeaveSession();

private:
    static ZoomSDKManager^ m_Instance = gcnew ZoomSDKManager;
};
```